**Build, command and server problems and their error messages**

Three kinds of setup trouble have recognizable messages in the TypeScript Model Context Protocol (MCP) client of the "Build an MCP client" tutorial. A wrong server path or a server that doesn't start, testable by running its command directly, is the thing to look for behind `Connection closed`. An unavailable `uv` or `node` command shows up as `spawn uv ENOENT` or `spawn node ENOENT`. A problem with the build folder or an unsuccessful TypeScript compilation is what to investigate after `Error: Cannot find module`.